**Is there a way to get Claude to look things up in the docs I keep in Dash on my Mac?**

Yes. The Claude marketplace lists a plugin called Dash for this purpose. Dash itself is the macOS API documentation browser, and the plugin lets Claude search and browse documentation from it. The listing summarizes the plugin in one line: "Search and browse documentation from Dash, the macOS API documentation browser." Once the plugin is added, your Dash documentation library is accessible directly from Claude, so a question about an API can be looked up in the documentation that you hold in Dash. The Dash page in the Claude marketplace carries an "Add to Claude" link for adding it.